Reading cached tokens on Claude Mythos 5.1 is billed at $0.25 per million, far below the $10 per million charged for base input. Writing to the cache costs more than base input, and the rate depends on the duration: $12.50 per million tokens for the 5-minute write and $20 per million for the 1-hour write. These are the model's rates for the feature called prompt caching.